**When the MCP Inspector CLI rejects `--load`**

A load-test command in the MCP Inspector CLI is rejected if its method is anything but `tools/call`. Putting `--app-info`, `--output-format`, `--list-stored-auth` or `--print-handoff` next to `--load` is refused too, as is any pair of incompatible `--load-*` flags. All of these mistakes look alike to a calling script: the CLI exits `1`, and the envelope's `code` is `load_flag_conflict`.